**Claude Code on the Team plan and the Enterprise plan: a comparison**

Anthropic includes Claude Code, its coding agent, in both the Claude Team plan and the Claude Enterprise plan. Enterprise contains everything in Team and adds advanced security, data and user management.

Team starts from $20 per seat per month, billed annually. That price excludes applicable tax, usage limits apply, and prices and plans are subject to change at Anthropic's discretion. Seat management is self-serve, and additional usage is charged at standard API rates.

| Area | Team | Enterprise adds |
|---|---|---|
| Coding | Claude Code with Code Review, scheduled tasks (beta), contribution metrics (beta) | Claude Security for managed vulnerability scanning (beta) |
| Other products | Claude Cowork, Artifacts, Claude Tag, Microsoft 365, enterprise search | |
| Access | SSO (single sign-on), admin controls | Role-based permissions, SCIM provisioning, tenant restrictions for personal accounts, network-level access control, IP allowlisting |
| Spending | Central billing, mixed seat types, up to $500 a month in pooled API credits | Spend limits for the organization, groups or individuals |
| Records and data | | Audit logs, the Compliance API, custom data retention controls |

Model control is another Enterprise capability. Admins on that plan choose which models people can use, and they can cap effort levels by role.

Security Center, a beta feature, is limited to Enterprise plans as well. It sits in Organization settings and compares an organization's security settings to Anthropic's recommended configuration, where there is one.

Single sign-on therefore does not separate the two plans, since both have it. SCIM, the standard for provisioning user accounts, and permissions assigned by role are listed among the Enterprise additions.